**Detecting an unfinished server tool or MCP call**

An async tool loop on the Claude Messages API has to notice server tool and MCP connector calls that haven't run yet, because the API executes them on the following request. The test is to take the call block's `id` and look for a later block in the same response whose `tool_use_id` matches. No match means no result. Then read `stop_reason` to decide what to send. The blocks to test are `server_tool_use` and `mcp_tool_use`.